Jonas, a mobile developer, can't remember which actions he has let Claude take freely in VS Code and which ones he blocked. His habit is to open several settings files side by side and compare them by eye.

The Claude Code VS Code extension shows this in one place from v2.1.269 onward. Jonas types `/` in the prompt box to open the command menu and selects **Permissions**. The entry displays the session's permission rules in their three kinds: Allow, Ask and Deny. From there he can add or remove rules stored in his user, project or local settings.

Rules from other sources are beyond its reach. **Permissions** can't edit a rule that comes from managed settings, which apply to an organization, and it can't edit an approval made for the current session only.